The trigger for compaction at a token threshold is the prompt size at which the Messages API summarizes a conversation. As tested on Claude Haiku 5.5, it defaults to 150,000 tokens, and the lowest value allowed is 50,000 tokens. Anthropic's October 21, 2026 test on that model ran both of these values, a trigger of 90,000 tokens between them, and a setting with no compaction.